**After my `tool_result` goes in, I want to read Claude's take on it. Which request setting exposes that?**

Set the `display` field of the `thinking` parameter to `"summarized"` in your Messages API request. With adaptive thinking on a model such as Claude Opus 5.6, the parameter in the Python SDK is:

```python
thinking={"type": "adaptive", "display": "summarized"}
```

What you want to read is interleaved thinking, meaning reasoning that happens between tool calls. It arrives as `thinking` blocks, so check every response of the tool loop and not only the first. A response to a request that returns a tool result can open with thinking about that result. It won't always, because under adaptive thinking Claude determines when a result needs more thought.